**Q: We rotate credentials on a schedule. Can I swap the SCIM token for Claude for Government without interrupting directory sync?**

Yes, because more than one SCIM token can be active at once. The token is the bearer credential your identity provider presents when it pushes users and groups. Follow this order on the Identity and access page and in your provider:

1. Generate a new token, copying its value when it appears, since it is shown only once.
2. Update the identity provider to use the new token.
3. Confirm that a sync succeeds.
4. Revoke the old token.

Leave revocation for last, since revoking a token in Claude for Government takes effect immediately.